**Q:** Newbie here. I have a customer's `uprof_` ID and want my server to find out if they're still connected to my Claude Platform OAuth app. What do I send?

**A:** Make a `GET /v1/user_profiles/{id}` request with that user profile ID in the path. It needs three more things:

1. The `oauth_app_id` query parameter, set to your app's client ID (such as `clid_01ABcDeFgHiJkLmNoPqRsTuV`).
2. The beta header `anthropic-beta: user-profiles-search-2026-08-30`.
3. Authentication as your app's operator service account.

Use a plain HTTP client or cURL for this call, because the Anthropic SDK doesn't send `oauth_app_id`. The answer comes back in `connection_status.type`. Claude Platform OAuth is in beta, so these parameters can change.